Some credentials held by a Claude Tag Bundle are changed in claude.ai. Anthropic's beta organization API has an Update Bundle Credential endpoint for changing a Bundle's credentials, so before calling it, check which kind of credential is involved. The ones edited in claude.ai are those whose `read_only` field is true.